# Comparison: an uploaded file as an image block or as a mounted resource

An attribute named `file_id`, holding the ID of a previously uploaded file, appears in several places in the `anthropic_beta_deployment` resource of the Anthropic Terraform provider. Two of those places are easy to confuse. One supplies an image for a message, and the other names a file with a mount path in the container.

| | Image in a message | Mounted file |
|---|---|---|
| Attribute path | `initial_events.user_message.content.image.source.file` | `resources.file` |
| Fields | `file_id` | `file_id`, `mount_path` |
| Sibling attributes | `base64`, `url` | `github_repository`, `memory_store` |

**As an image.** Initial events are sent to each session immediately after it is created, and a user message among them can include an image content block. The block's optional `source` attribute gives the image data in one of the forms `base64`, `file` and `url`. The `file` form points to an earlier upload by its `file_id`, whereas the `url` form gives the URL of the image to fetch.

```terraform
image = { source = { file = { file_id = "<file_id>" } } }
```

**As a resource.** The `resources` attribute has three optional nested attributes, `file`, `github_repository` and `memory_store`. Its `file` adds a second field, `mount_path`, the mount path in the container. When `mount_path` is omitted, it defaults to `/mnt/session/uploads/<file_id>`.

```terraform
file = { file_id = "<file_id>" }
```

In both snippets, `<file_id>` stands for a real ID. Only the resource form has a mount path; the image form has no field other than `file_id`.